**Keeping Excel, PowerPoint and PDF documents on brand with Claude**

An organization that wants every spreadsheet, slide deck and PDF to match its brand can capture the rules in a custom skill, a package of its own knowledge that it uploads for Claude. Those rules can cover colors, fonts, layouts, where and how the logo appears, and the professional tone of the messaging. The Claude Cookbook demonstrates this in its custom skills tutorial, published October 15, 2025, with files taken from `custom_skills/applying-brand-guidelines` and uploaded under the display name "Corporate Brand Guidelines".